**How can I see the version history of an agent in Claude Managed Agents? And is there a call to fetch or remove one specific version from that history?**

Versions are a nested resource under agents in the SDK's beta namespace. The call that lists them is:

```
Python / TypeScript:  client.beta.agents.versions.list
Go:                   client.Beta.Agents.Versions.List
```

Listing is the only thing that the agent versions resource does. It has no `retrieve`, `create`, `update`, `delete` or `archive`, so a call like `agents.versions.retrieve` won't exist. The other agent operations sit one level up on `client.beta.agents`, which offers `create`, `retrieve`, `update`, `list` and `archive`.